**`ReclaimOlderThanMs` takes milliseconds**

`ReclaimOlderThanMs` in Go, `reclaim_older_than_ms` in Python and `reclaimOlderThanMs` in TypeScript name one option of the work poller, the SDK helper that claims sessions from a self-hosted environment's queue in Claude Managed Agents (beta). It makes the poller reclaim work items that were claimed but never acknowledged within the given time. The unit is milliseconds, so a value of 30000 describes a window of 30 seconds.